Ski resorts pay for their own Claude usage in a snow-report writer. Its team is debating two ideas for the machine identity that does the charging: swap in a fresh one, or shut the current one down.

Under Linked billing (beta on Claude Platform), that identity is the operator service account, the only account that can bill linked customers. With resorts already linked, each idea breaks something different:

| Action | What stops |
| --- | --- |
| Change the operator to another account | Billing through customers' OAuth tokens |
| Archive the operator | All billing as the app |

After a change, the earlier service account also stops billing customers shortly afterward. After either action, `auth.claude.com` refuses every refresh of a working token with `unauthorized_client`. Neither step is routine housekeeping once customers depend on the app.